**Troubleshooting: Claude Code ignores an `allowRead` entry in my repository**

*Symptom:* `sandbox.filesystem.allowRead`, the key that re-opens reading inside a blocked region, lists a path, yet sandboxed commands still cannot read it.

**The `.` entry is in the wrong file.** The configuration `{"sandbox": {"filesystem": {"denyRead": ["~/"], "allowRead": ["."]}}}` restricts home directory reads and keeps the project readable when it lives in project settings, where `.` is the project root. Placed in user settings, `.` resolves to `~/.claude`.

**The path is a hidden credential location.** Any settings file accepts `allowRead`, but an entry in project or local settings is ignored if it names a credential location that Claude Code hides by default, or a path inside one.

**Your organization restricted the list.** Entries merge across the settings files a session loads unless `sandbox.filesystem.allowManagedReadPathsOnly` is set. That Boolean is allowed only in managed settings and defaults to `false`. With `true`, only managed `allowRead` entries count, although `denyRead` entries from every loaded scope still merge.

**A read-blocking permission is active.** While `permissions.blockReadsOutsideWorkingDirectories` covers sandboxed commands, entries from repository settings are excluded.

**Managed settings or `--settings` contain a stricter rule.** Claude Code can drop a repository's `allowRead` entries when either one includes certain keys or a read deny, such as a `denyRead` entry.

**Your own `ask` list blocks reads.** `sandbox.filesystem.ask` (Claude Code v2.1.354 or later) lists paths that need approval before use. When an `ask` entry in user settings blocks reads, Claude Code excludes some of the repository's `allowRead` entries, such as those at or inside the blocked path.